# Troubleshooting `tools/call` in MCP 2026-07-28

These entries cover `tools/call`, the Model Context Protocol (MCP) method by which a client invokes a server's tool, in specification version 2026-07-28. `CallToolResult` is the result object that the server returns.

**The client rejects a result that has no `resultType`.**
Check which protocol version the server implements. Earlier versions do not include `resultType`, the field that tells a client how to parse the result, and a client receiving such a result MUST treat the missing field as `"complete"`. If the server implements 2026-07-28, the fault is on its side, because it MUST include the field.

**The LLM cannot tell that a tool failed.**
Look at how the server reports the failure. An error that originates from the tool SHOULD be placed in the `CallToolResult` with `isError` set to true. When it is sent as an MCP protocol-level error response instead, the LLM cannot see that an error occurred and cannot self-correct.

**The client records a failed call as a success because `resultType` is `"complete"`.**
That value does not indicate success. The specification's examples for invalid input and for missing required arguments both keep it, and they signal the failure through `isError` and an explanatory text block:

```json
{"resultType": "complete", "content": [{"type": "text", "text": "Invalid arguments for tool calculate: Missing required property 'expression'"}], "isError": true}
```

**The progress token was put among the tool's arguments.**
Move it out of `arguments` and into `params._meta` under the key `progressToken`, alongside the three `io.modelcontextprotocol/` keys:

```json
"_meta": {
  "io.modelcontextprotocol/protocolVersion": "2026-07-28",
  "io.modelcontextprotocol/clientInfo": {"name": "ExampleClient", "version": "1.0.0"},
  "io.modelcontextprotocol/clientCapabilities": {},
  "progressToken": "oivaizmir"
}
```